The `org:admin` token of an admin-role service account is the credential that a rotation job should send when it updates the secrets in an OpenTelemetry destination's headers on the Claude API. Those headers are how the API authenticates to your observability platform when it delivers spans. An API key is the wrong choice for this job. If the API refuses the key, the update doesn't take effect and the old credentials stay on the destination. Deliveries then fail as soon as the observability platform revokes those old credentials.